**How to Take a First Practical Step with Claude Cowork This Week**

After finishing the Claude Academy course "Introduction to Claude Cowork", pick a single exercise and complete it this week. Four of the options the course offers are laid out below with their steps.

**Option A: Install a plugin**
1. In Claude Cowork, go to Customize → Plugins.
2. Find the plugin that is closest to your role and install it.
3. Run it against this week's version of your work.

**Option B: Set up memory**
1. Decide between the two routes, which are a global instructions block and a project.
2. For the first route, write the global instructions block. Five sentences is the length the course proposes for this exercise.
3. For the second route, identify a stream of work you are already in and create a project for it.

**Option C: Add another surface**

A surface is a place where you work with Claude. Claude in Chrome and Claude in M365 are two such surfaces, and you install the one you want.
1. Work out where most of your real work happens.
2. Install whichever of the two aligns with that answer.
3. Use it on one task.

**Option D: Share something you built**
1. Choose what to pass along. It can be a use case you found valuable, a workflow that produced great results, or a skill you have built.
2. Share it with your team. Seeing a colleague's working example can help teammates get more comfortable working with Claude.